Finding which Zoom cloud recordings a user has between two dates takes three steps: format the dates, send an authenticated request, and read the meetings that come back. Each date drops its time portion through `toISOString().split('T')[0]`, the request carries a Bearer token in its `Authorization` header, and the results sit in `response.data.meetings`.

```javascript
const from = new Date(Date.now() - 7 * 24 * 60 * 60 * 1000).toISOString().split('T')[0];
const to = new Date().toISOString().split('T')[0];
```

For the request itself, the Zoom plugin's Recording & Transcription guide (anthropics/knowledge-work-plugins) calls `GET https://api.zoom.us/v2/users/me/recordings?from=${from}&to=${to}`.